**Q: Claude tried to tweak my Claude Code settings and got "Writes to Claude Code settings files are blocked." The file sits in a folder Claude normally works in, so why the refusal?**

That tool error appears when two things are true at once: Claude Code treats the target file as one of its settings files, and the setting `permissions.blockWritesOutsideWorkingDirectories` is on. The message begins like this:

```text
<path>: Writes to Claude Code settings files are blocked while permissions.blockWritesOutsideWorkingDirectories is on, because a settings file can lift that block.
```

The reason is in the last clause. The setting stops Claude from writing outside the session's working directories, and a settings file is able to lift that block. Claude Code therefore refuses Claude's writes to settings files while the setting is on. You can still edit the file yourself.